# Decision guide: skill frontmatter or subagent frontmatter for a Claude Code hook?

Settings files and plugins are two homes for Claude Code hooks. Skills and subagents are two more: either can declare hooks in its YAML frontmatter, in the same configuration format that settings-based hooks use. Lifetime and workspace trust separate the two choices.

**Choose a subagent when the hook belongs to one delegated job.** Claude Code runs a subagent's hooks only while that subagent is running and removes them when it finishes. A `Stop` hook written there is converted to `SubagentStop`, the event Claude Code fires when a subagent completes.

**Choose a skill when the hook should begin at invocation and outlast the task.** Nothing in a skill's hooks runs until you or Claude invoke the skill. Removal comes when you exit, or when you leave the conversation with a command such as `/clear` or `/resume`. The `once` field lets you remove a hook earlier than that.

**Check trust before running with `-p`.** The rules differ for project-level components:

| Hook location | Trust rule | In a `-p` session in an untrusted folder |
| :- | :- | :- |
| Project skill | Same workspace trust rule as hooks in settings files | Can run |
| Project subagent | Runs only after you accept the workspace trust dialog for the folder the agent file came from | Doesn't run, because `-p` doesn't count as accepting the dialog |

A project subagent's hooks therefore need that dialog accepted first, while a project skill's hooks can execute in a folder you never marked as trusted.